Knowing which organization runs an agent in Claude Managed Agents depends on a URL that you collect ahead of time. Ask each customer for it once, over a channel that lets you confirm who they are, and verify that it begins with `https://identity.anthropic.com/issuers/`. Keep the whole URL on the customer's account or accounts. Later, accept a workload authorization grant (the beta, request-only JWT that identifies an agent) only if its `iss` equals a saved value exactly. That URL is the customer issuer.